Pulling an agent's JSON out of a `tool_use` block is unreliable in the Claude Agent SDK. With structured outputs on, the agent submits its object by calling the `StructuredOutput` tool, and it calls again whenever the object doesn't match the schema, so any given `tool_use` input might be a rejected attempt. The validated version is delivered on the result message, in the `structured_output` field. A TypeScript loop over `query()` reads it like this:

```typescript
if (message.type === "result" && message.subtype === "success" && !message.is_error && message.structured_output) {
  console.log(message.structured_output);
}
```